Logging Claude's reasoning, tool calls and text from one response means branching on each block's type: `thinking` blocks expose `block.thinking`, `tool_use` blocks expose `block.name` and `block.input`, and `text` blocks expose `block.text`. The Python script below does so for Claude Sonnet 4.6 with a 10,000-token manual thinking budget and interleaved thinking (thinking between tool calls). Note that the beta header it uses is deprecated on Claude Sonnet 4.6. The Anthropic SDK sends the header through `client.beta.messages.create`.

```python
import anthropic

client = anthropic.Anthropic()
calculator = {
    "name": "calculator",
    "description": "Perform arithmetic calculations.",
    "input_schema": {
        "type": "object",
        "properties": {"expression": {"type": "string"}},
        "required": ["expression"],
    },
}

response = client.beta.messages.create(
    model="claude-sonnet-4-6",
    max_tokens=16000,
    thinking={"type": "enabled", "budget_tokens": 10000},
    tools=[calculator],
    messages=[{"role": "user", "content": "What is 150 times 50?"}],
    betas=["interleaved-thinking-2025-05-14"],
)

for block in response.content:
    if block.type == "thinking":
        print(block.thinking)
    elif block.type == "tool_use":
        print(block.name, block.input)
    elif block.type == "text":
        print(block.text)
```